**New Claude projects on Team and Enterprise plans**

*Our company is on a Team plan. Can we try the new version of projects, how would I tell if I have it, and will it convert the projects we've already built?*

The new version of Claude projects, where one conversation is split into parallel cloud threads, is in beta on both Team and Enterprise plans. Your organization's owners control whether it's turned on.

To check, click "New project" in chat or Cowork. If you have the new version, a **Project coordinator** switch appears.

Your existing projects aren't converted for you. On Team and Enterprise plans they remain on the current version unless the person who created a project upgrades it.